**Blank spend cap versus $0 spend cap**

A spend cap in Claude for Government limits an organization's spending from its billing account in a 5-hour or 7-day window, and a blank cap behaves very differently from a cap of $0. Leaving a cap blank means there is no limit on that window. A cap of $0 refuses the organization's requests billed to the account until a tenant administrator raises or clears the cap.